While adapting a lesson generator for his district, a curriculum developer wonders whether he should choose each element by the look he wants, a shaded box here and a grid there.

The `k12-lesson-plan-creation` skill in anthropics/k12-teacher-skills takes a different approach in `lesson.json`, the file holding a lesson's content. Its block types are a content inventory, not a layout, and Claude picks a block by what the content is rather than how it should look. Each type states a meaning. An `answer_box` says there is room to write here. A `callout` marks a task, a note, a support or the standard. A `fill_table` is a grid that students fill in, and `cards` are parallel items. A `group` keeps its blocks together, while a `page_break` starts a new page. On the canvas, each block is then rendered however serves the page.